Kenji tests a mapping web app in which pressing the mouse wheel button does something different from an ordinary click. He is wiring his test runner to the Claude beta Messages API and asks whether the browser tools cover that third button.

They do. The `browser` toolset includes `middle_click`, whose input type is `BetaBrowserMiddleClickInput`. It performs a middle-click in one of two ways: at a viewport coordinate, or on an element by reference.

In this API, a viewport coordinate is a point measured in viewport pixels, with `x` counted from the left edge and `y` from the top edge. An element reference is a string such as `"ref_7"` returned by an earlier `read_page` or `find` result. References belong to the tab that produced them and go stale after navigation or a major re-render, so Kenji's tests should fetch fresh ones after either event.